# Naming the workspace for an organization-scoped key in Rust

A platform team runs a nightly Rust job that uses Claude to tag support tickets. They are switching the job to a service account API key that is scoped to their whole organization, and they want the usage to go to the support team's workspace. The key alone covers the organization, so they wonder where the workspace goes.

It goes in a request header. When the Anthropic Rust SDK (beta) authenticates with a personal or service account key scoped to the organization, set the workspace ID in the `anthropic-workspace-id` request header. The Rust SDK has a per-request option for selecting the workspace.

The rule also covers a teammate who tests the ticket tagger locally with a personal key scoped to the organization: that person's requests need `anthropic-workspace-id` set as well.